Ten seconds after sending a request, Chloe sees that Claude Code is reworking the wrong service. Her habit has been to close the terminal window, open a new one and explain the whole background again, which costs her the twenty minutes of discussion that came before.

There is a lighter way to interrupt. Pressing Ctrl+C in Claude Code cancels the current generation in the middle of a task. Chloe then tells it what to do instead, for example:

```
Wrong service. Make that change in the notifications service instead.
```

She has no need to start the conversation over. Ctrl+C stops the generation under way, and her new instruction continues in the same Claude Code conversation.